**What values can `operation` have on a memory version, and where do an agent's file writes fit in?**

A memory version is one recorded change to a memory in a Claude API memory store (beta), and its `operation` takes one of three values:

- `created`: the memory was created. This is the first version in any memory's lineage.
- `modified`: an update changed the memory's `content`, its `path`, or both.
- `deleted`: the memory was deleted.

Writes that an agent makes through the filesystem mount show up as `modified` too. The same values work as a filter on List Memory Versions:

```
GET /v1/memory_stores/{memory_store_id}/memory_versions?operation=modified
```